David Horn, who leads AI at Brex, argued in Anthropic's case study that features will not be enough to set spend management products apart. "As AI makes software development more accessible, technical features alone won't differentiate solutions," he said. What will really matter, in his view, is Brex's expertise in compliance and its strategic collaborations. Horn claimed that these are the areas where Brex excels and the reason it will continue to lead in spend management.